# A pairing conversation about agent versions in Claude Managed Agents

Priya and Tom were working in the Python SDK on Claude Managed Agents, which is in beta, when Tom wrote his first session call for the Claude API.

```python
session = client.beta.sessions.create(
    agent=agent.id,
    environment_id=environment.id,
)
```

**Tom:** Where do `agent` and `environment` come from? Does this call create them?

**Priya:** It doesn't. You create each one separately beforehand, and this call only references their IDs. What you get back is a session, an instance of that agent inside that environment. It keeps the conversation history from one interaction to the next.

**Tom:** I never said which version of the agent I wanted.

**Priya:** The form of the argument said it for you. Agents are versioned resources, and a bare ID string means the latest version.

**Tom:** Suppose we publish a second version and want to try it on a few jobs while the rest stay on the first.

**Priya:** Then the jobs that stay need an object in place of the string, with `type` set to `"agent"`, the `id`, and the `version`:

```python
pinned_session = client.beta.sessions.create(
    agent={"type": "agent", "id": agent.id, "version": 1},
    environment_id=environment.id,
)
```

**Tom:** So that session runs version 1 even when a newer one exists.

**Priya:** Yes. Pinning gives you exact control over which version runs, and it lets you stage the rollout of new versions independently. Keep the string for cases where the latest version is the one you want. If this ever moves to Amazon Bedrock, expect to revise it, because most of the standard session samples need changes there.